When a team is planning execution with engineering and needs to find scheduling or resource conflicts, it helps to see what runs in parallel, what runs in sequence, how long each item lasts, when it begins and ends, and which items depend on others. The roadmap-update skill in Anthropic's Product Management plugin (anthropics/knowledge-work-plugins) assigns that job to a calendar-based format, the Timeline / Gantt view. The same skill advises against using this view with external audiences, since it sets expectations of false precision.